**Can I fetch last month's posture result?**

*I called the Compliance API's Security posture endpoint a month ago. Is that response saved somewhere for me to pull again?*

The call didn't save it. A request to `GET /v1/compliance/organizations/{organization_id}/security_posture` stores no result. It evaluates the organization's security controls at the time of the request and returns them, and calling again produces a new evaluation. The endpoint also has no subresources and accepts no query parameters, so you can't ask it for an earlier date; any query parameter returns 400.

To track results over time, save each response yourself, keyed by `organization_id` and `evaluated_at`. Saved responses also let you compare control `id` values and spot a control that an earlier response listed and a later one omits.